A recipe app's new backend engineer inherits the code that uploads cookbook documents for Claude to read. While cleaning it up, she finds the string `files-api-2025-04-14` in the upload module and wonders whether that code needs updating and where to begin.

That identifier belongs to Claude's Files API, the part of the Claude API for uploading files, downloading them and referencing them in messages. Code written against `files-api-2025-04-14` has a documented way forward: Anthropic publishes migration steps for it in the Files API documentation on platform.claude.com.

She can search the repository for every occurrence of `files-api-2025-04-14`, which tells her where the older code lives, and then follow the published migration steps at each place. The same documentation describes upload, download, referencing in messages and the supported types, so she can check the updated code against it.